One hour or five minutes: a reviewer reading TypeScript code for Claude API prompt caching can tell which lifetime a cached content block has by looking inside its `cache_control` value. An object holding only `type: "ephemeral"` means the entry lives for the default 5 minutes. An object that also includes `ttl: "1h"`, written in full as `cache_control: { type: "ephemeral", ttl: "1h" }`, means the entry lives for 1 hour. That lifetime is the time-to-live, and `ttl` is the field that sets it explicitly.